Halfway through the month, a marketing analyst at a travel company notices that one ad campaign is spending faster than planned. She has to slow it down, revisit who sees the ads, and send her director fresh numbers by Friday. Can one tool in Claude do both the adjusting and the reporting?

Markifact's marketplace listing for its Claude plugin, Display & Video 360 by Markifact, describes both. It says that Markifact's Display & Video 360 MCP manages budgets, pacing, targeting, channels and keyword lists in Display & Video 360 (DV360), and that it pulls reports.

Her overspending problem falls under budgets and pacing. The question of audience and placement falls under targeting, channels and keyword lists. The numbers for her director come from the reports that the MCP pulls. According to the same listing, each change she makes this way waits for her approval.